Before approving a plan to put Zoom meetings into a field-service app, a software architect named Oluwaseun wants to know what sits between his team's JavaScript and the phone itself. He needs to draw the pieces for a design review.

According to the `zoom-meeting-sdk-react-native` skill in the partner-built Zoom plugin (Anthropic's repository anthropics/knowledge-work-plugins), the Zoom Meeting SDK for React Native has three parts:

1. A JS wrapper, whose surface is the package `@zoom/meetingsdk-react-native`.
2. A native bridge.
3. The iOS/Android SDK layers.

The skill's notes reflect this layering: the native iOS/Android Meeting SDK dependencies still have to be configured, and `joinMeeting` and `startMeeting` return numeric codes from the native layer. Oluwaseun can find the structure described in `concepts/architecture.md`, and the bridge's behavior differences and gotchas in `references/native-bridge-notes.md`.